A translation agency's subtitle pipeline marks a job complete and closes the connection whenever the agent goes quiet. Several jobs were archived half done, because the agent had only paused for a go-ahead.

On a Claude Managed Agents stream, an idle status event is not always the end. The Java client looks at its stop reason:

```java
if (event.isSessionStatusIdle()) {
    if (!event.asSessionStatusIdle().stopReason().isRequiresAction()) break;
}
```

When `isRequiresAction()` is true, the stop reason is `requires_action`: the session is waiting on the client, so the loop keeps streaming. For any other stop reason, the client breaks out. This check sits inside the loop over `client.beta().sessions().events().streamStreaming(session.id())`, both on a first connection and after a reconnect. Looping over that stream directly takes Java SDK 3.3.0 or newer.